Sending a plain-language text message and having an agent do the financial work is how users interact with Rowan. The agent runs on Claude and belongs to Rocket Money, the personal finance app whose millions of users rely on it for tracking spending, canceling subscriptions, negotiating bills, and setting savings on automatic. Anthropic's case study on the company describes Rowan as Rocket Money's newest innovation.